**Which kinds of connectors can offer the Continue with Claude sign-up? Ours is remote, but users paste their own server URL first.**

Being remote meets one condition, but the URL field rules yours out as it stands. Sign-up from a connector, part of the signing in with Claude beta, isn't available when Claude shows a form before the connector connects. A field for a server URL counts as such a form, and so does a region picker.

Check your listing's authentication setting too. **Authentication requirement** has to be **Always required**. These conditions sit alongside other prerequisites, including a published, Verified listing that has one server address.